**For a scheduled alert from a Zoom chat bot, the cron job just refreshes a user token and posts a channel message, correct?**

No, those steps belong to the other approach, where the Zoom Team Chat API sends as a user. A bot's alert goes through the Zoom Chatbot API, and the team-chat skill of the Zoom plugin (a partner-built Claude plugin in Anthropic's knowledge-work-plugins GitHub repository) lays out a different order for it. First the cron job, the scheduled task that starts the run, triggers. It then requests a bot token. With that done, it sends a message card. So the bot flow differs in both the token and the output: a requested bot token instead of a refreshed user token, and a message card instead of a channel message.